To catch unexpected growth in what Claude can reach from Slack, a developer at a ride-sharing company snapshots the organization's named access sets each morning and alerts on any difference. The job treats an unchanged snapshot as "nothing new exists."

Those access sets are Claude Tag Bundles, named groups of access such as connectors and repositories, and the snapshot comes from List Bundles in the Claude Tag API. The API is in beta and available to Claude Enterprise organizations only; reading needs just the `read:claude_tag` scope.

The job's conclusion is too strong. When Claude Tag creates a Bundle for a channel, Claude Tag manages that Bundle, and the API leaves managed Bundles out. One can exist without the snapshot changing. The alert should describe its scope as listed Bundles only, and the audit should include a check of claude.ai for access that the lists leave out.